`rescheduling` is one of four status values for a Claude Managed Agents session, alongside `running`, `idle` and `terminated`. It indicates that a retryable error has occurred and that the session is now (re)scheduling. A session in this state is ready to be picked up by the orchestration system, and the next status in the lifecycle is `running`.